A dashboard that must run against both Claude Platform on AWS and Claude Models on Google Cloud (Anthropic managed) can't rely on the Admin API's legacy reports. The legacy `GET /v1/organizations/cost_report` is missing on both, and `GET /v1/organizations/usage_report/messages` exists only on Google Cloud. The reporting that both platforms do offer is the beta usage and cost analytics pair, `/v1/organizations/analytics/usage` and `/v1/organizations/analytics/cost`.